**Ownership and location of `/etc/claude-desktop-ssh/settings.json`**

`/etc/claude-desktop-ssh/settings.json` holds the no-connection time limit for Claude Desktop SSH remote sessions on a Linux host. Root must own the file and every folder above it, and other accounts can read them but can't write to them, as with mode `0644` on the file and `0755` on the folders. They must be on the machine's own disk or in the container's image, not on a network share. If SSH logins start in a container, write the file in that container's own `/etc`.